**Data residency with Claude apps gateway and the Anthropic API**

Data residency in a Claude apps gateway deployment depends on the upstreams, the model providers that the gateway forwards requests to. Inference data, which consists of prompts and completions, travels from the Claude Code CLI to the gateway and then to the upstream. When the Anthropic API is one of the configured upstreams, the organization's existing data-handling agreement applies to that inference path.